**The Monday report didn't run**

Rafael, an operations manager, set up one new scheduled task the day his company moved Claude Desktop to a new third-party (3P) configuration. The following Monday, his long-standing inventory report never ran, although it was in his list.

That report arrived through the automatic copy of earlier third-party sessions, which brings work stored on the computer under a previous third-party configuration. Normally each scheduled task keeps its on or off state. There is an exception: when you have already made a scheduled task under the new configuration, your earlier tasks in the same tab, Claude or Code, can arrive turned off.

Rafael should go through the copied tasks and turn on the ones he still needs. While there, he should set each task's model again, because every copied task arrives with **Default model**.